A turn can end in Claude Code without any verdict on the active goal, and a running background task is one reason why. Suppose Claude launched a test suite as a background shell command, or handed a task to a subagent, and that work has not finished when Claude's turn is over. Evaluation is skipped on that occasion and put off until a subsequent turn closes with no background work in progress. This deferral is part of how `/goal`, the command that keeps Claude working toward a stated condition, handles evaluation.